# Code review: in-stream file rewind with the TypeScript Agent SDK

The pull request adds a safety net to an agent built on the TypeScript Claude Agent SDK. It uses file checkpointing, where each prompt that starts a turn is a checkpoint and its user message's UUID is the point that files can be restored to.

```typescript
import { query } from "@anthropic-ai/claude-agent-sdk";

async function main() {
  const response = query({
    prompt: "Refactor the authentication module",
    options: {
      enableFileCheckpointing: true,
      permissionMode: "acceptEdits" as const,
      extraArgs: { "replay-user-messages": null }
    }
  });

  let safeCheckpoint: string | undefined;

  for await (const message of response) {
    if (message.type === "user" && message.uuid) {
      safeCheckpoint = message.uuid;
    }
    if (yourRevertCondition && safeCheckpoint) {
      await response.rewindFiles(safeCheckpoint);
      break;
    }
  }
}

main();
```

**Blocking: the filter is too loose.** Because `safeCheckpoint` is overwritten on every match, a user message carrying a tool result would replace the real checkpoint with a UUID that isn't one. Match only replayed prompts:

```typescript
if (message.type === "user" && "isReplay" in message && message.isReplay && message.uuid) {
  safeCheckpoint = message.uuid;
}
```

**Blocking: undefined placeholder.** `yourRevertCondition` has no definition. Replace it with our own logic, for example a validation failure, error detection or user input.

**Approved: options.** `enableFileCheckpointing: true` tracks the changes, `acceptEdits` approves file edits without a prompt, and `replay-user-messages` is required to get UUIDs in the stream.

**Approved: structure.** Holding only the latest checkpoint suits a "go back to the last safe state" design. Calling `response.rewindFiles()` inside the `for await` loop and then breaking is the right shape for rewinding during the stream, and it needs no session ID.

**Note:** `rewindFiles()` won't undo subagent edits, and it reverses a Bash command's change only if a tool such as Write or Edit had modified that file in the main conversation.